**Q: What's configurable for hires and exits in the employment-legal plugin?**

The practice profile of the employment-legal plugin, part of Anthropic's anthropics/claude-for-legal repository, has one group of settings for each, with four items apiece.

Hiring review covers the offer letter template, the posture on restrictive covenants, the background check vendor and the standard at-will language.

Termination review covers the severance framework, the release language, final pay timing rules per state and high-risk flags.

Running `/employment-legal:customize` lists both groups with a one-line summary of the current value, and you can change a single item, such as the background check vendor or the severance framework, without redoing the cold-start interview that first built the profile.